An IT architect is asked whether each department needs its own separately designed AI system. Engineering wants something that stays on a long task, the people team wants help with a large body of internal documents, and other groups have jobs particular to their function.

Anthropic's own experience, as reported in its Enterprise AI Transformation Guide, points to a shared foundation. Anthropic says it integrated Claude throughout company operations, and that teams ranging from Engineering to People Operations build agents with Claude. Those agents cover three kinds of work: operating across long time horizons, managing in-depth knowledge bases, and handling function-specific tasks. According to the guide, all of them rest on the same core agentic building blocks. For the architect, this is an example of one company serving very different departments from a common set of components.